**Worked Example: Matching Tasks to Phished Tools in Claude**

Consider a user who manages a Phished tenant, that is, their own Phished environment, and who has connected it to Claude through the Phished MCP server. That server gives Claude a direct connection to the tenant so the user can control it. According to Phished, every endpoint in the Phished API is accessible this way, so the product can essentially be run from a local Claude instance.

The user has two sets of tasks. Each task below is matched to the connector tool that is named for it.

*Configuring the tenant*

1. To add a domain, the matching tool is `create-domain`.
2. To set up an SMTP profile, it is `create-smtp-profile`.
3. An SSO configuration calls for `create-sso-configuration`.
4. A new entry on the allow or block list calls for `create-allow-block-list-entry`.

*Preparing simulation and branding content*

5. The simulation template is made with `create-simulation-template`.
6. The landing page is made with `create-landing-page`.
7. Email branding is covered by `create-email-branding-template`.
8. A button response is added through `create-button-response`.

The order shown is only the order of this example. In all eight cases the tool name is the word `create` followed by the object, with hyphens between the words, so the right tool can be found from the name of the thing to be created.